The numbers 64 and 1,024 are the character ceilings to remember when writing metadata for an Agent Skill, the instruction package that Claude reads from `SKILL.md`. The smaller limit governs the Skill's identifier and the larger one governs its summary, which must also hold some text. XML tags are disallowed in both, and neither can be omitted. In the file's YAML frontmatter, the 64-character field is `name` and the 1,024-character field is `description`.